**I work offline a lot, on trains mostly, and I'd rather Claude Code didn't try re-cloning our private plugin marketplace whenever it can't reach the server. Is there a switch?**

There's an environment variable for it:

```bash
CLAUDE_CODE_PLUGIN_KEEP_MARKETPLACE_ON_FAILURE=1
```

By default, when the background auto-update check (Claude Code's unattended refresh after a session starts) can't reach or authenticate to the remote, Claude Code attempts a fresh clone of the marketplace, keeping your old checkout if that clone fails. With the variable set, Claude Code keeps the existing checkout and doesn't attempt the re-clone in those failure cases. Your plugins carry on working from the last synced state.